**The production gate principle**

The production gate principle governs Claude Code in CI/CD: the agent may act up to the production gate and cannot pass it. Branch protection turns the agent's writes into PRs with no direct path to main. A production deploy hook holds the release until a named release manager authorizes it. Per-environment permission tiers set how much the agent may do along the way. Every non-interactive run uses the agent's own identity, which keeps its actions distinct from the triggering engineer's in the pipeline log.